**Q: Is Claude Platform on AWS drawing on the same capacity as the regular Claude API? I figured so, since Anthropic operates both, which would make it useless as a fallback.**

The pools are distinct. Claude Platform on AWS has a capacity pool that is separate from the first-party Claude API's, and also separate from Amazon Bedrock's. You can run workloads on more than one of these platforms and fail over from one to another.

A design with the first-party Claude API as primary and Claude Platform on AWS as the fallback is therefore possible, as is pairing Claude Platform on AWS with Bedrock. When Bedrock is part of the mix, account for its different base URLs, API surface and feature release schedule in your failover code.